"What's working" and "What isn't" are two bulleted lists in the output template of the growth-pulse skill from Anthropic's Small Business plugin. Items in both lists must be specific and must include the number. Items under "What isn't" carry one extra requirement, which is the likely cause.

```
### What's working

- <Specific, with the number>

### What isn't

- <Specific, with the number and the likely cause>
```